A thread session in Claude Tag, Claude inside Slack, belongs to one thread. Two threads in the same channel are two separate sessions, and each has its own sandbox, an isolated working environment where Claude reads documents and runs code. Sessions don't share state directly, even when their threads sit side by side in one channel.